The new version of Claude projects, a beta that is rolling out gradually, is one place to continue work from Dispatch, the retired Claude Cowork feature. Users who have it can start a project and message Claude from a phone. Claude can work with files on the user's computer while that computer is awake and connected. To use those files, connect a folder on the computer, then ask Claude to run a thread there. Projects don't match Dispatch feature for feature.